**What a clean replay looks like in the response**

Suppose a harness sends a thinking block back to Claude Fable 5.2 with the system prompt, tools and earlier messages exactly as they were when the block was produced, along with the `thinking-binding-controls-2026-08-01` beta. The preserved-thinking check on the Claude API finds a match with the block's signature, so nothing is dropped and there is nothing to report. The `drop_block_probe.py` self-test calls this case the honest replay. The response field that shows the clean result is `input_transformations`, and its expected value is an empty array.

```text
input_transformations: []
```